While tidying his Claude Code plugin, Tomasz moved some folders and left the server file listed as `./sub/../x.json`. The file is still inside the plugin, so he is surprised that its servers no longer load and that Claude Code reports `path not read`.

Claude Code rejects any `..` part in the path of an MCP or LSP server file, even when the path ends up inside the plugin directory. As the maintainer, Tomasz fixes this in two steps. He keeps the server file inside the plugin directory, and he names it in the plugin's manifest or in its marketplace entry with a path that begins with `./` and contains no `..`:

```text
./servers/x.json
```

An absolute path is refused as well, so spelling out the full location on disk would not help.